`workspace_ids` is an optional list of strings on the `anthropic_beta_telemetry_destinations` data source in the Anthropic Terraform provider. When it is set, the data source returns only the telemetry destinations that cover at least one of the listed workspaces, whose IDs have the form `wrkspc_...`. The limit is 100 IDs, sent as `workspace_ids[]`. An empty list matches nothing. A destination's state does not exclude it: enabled and disabled destinations can both match.